Getting a local file onto Claude Platform over raw HTTP takes a form upload rather than a JSON body. cURL's `-F` option attaches the file under the field name `file`, and the request is posted to `https://api.anthropic.com/v1/files`:

```bash
curl -X POST https://api.anthropic.com/v1/files \
  -H "x-api-key: $ANTHROPIC_API_KEY" \
  -H "anthropic-version: 2026-10-21" \
  -F "file=@path/to/file.txt"
```

Only the API key and the version `2026-10-21` appear as headers in this documented call. The `Content-Type: application/json` and `anthropic-beta` headers seen on Claude Managed Agents (beta) session and agent requests are both left out here.